The version bump for `anthropic`, the Claude API's Python SDK, drops out of the 0.x to 1.x upgrade in two cases. When the dependency is already at 1.x, the bump is skipped and the work is only a call-site cleanup, meaning edits to the code that uses the SDK. When no manifest declares `anthropic`, as with a bare scripts directory or a transitive dependency, no manifest gets created: the code is upgraded and an install command supplies the package.